# Refactoring a long builder chain into named parts (Claude Managed Agents, Java)

Nested builders in the Anthropic Java SDK become hard to read when an agent for Claude Managed Agents (beta) is defined in one expression. Extracting variables shows the structure without changing any behavior.

The deepest nesting is the agent toolset. This version applies the auto permission policy as its default configuration and switches off both web tools:

```java
var defaults = BetaManagedAgentsAgentToolsetDefaultConfigParams.builder()
    .permissionPolicy(BetaManagedAgentsAutoPolicy.builder().build())
    .build();

var agentToolset = BetaManagedAgentsAgentToolset20260401Params.builder()
    .defaultConfig(defaults)
    .addConfig(BetaManagedAgentsWebFetchToolConfigParams.builder().enabled(false).build())
    .addConfig(BetaManagedAgentsWebSearchToolConfigParams.builder().enabled(false).build())
    .build();
```

With that extracted, the agent definition is short. Here `githubServer` is a URL MCP (Model Context Protocol) server description named `"github"`, and `githubTools` is the MCP toolset for it:

```java
var agent = client.beta().agents().create(AgentCreateParams.builder()
    .name("GitHub Assistant")
    .model(BetaManagedAgentsModel.of("claude-opus-5-6"))
    .addMcpServer(githubServer)
    .addTool(agentToolset)
    .addTool(githubTools)
    .build());
```

Both `addTool` lines stay. The builder accepts the call more than once, and the agent ends up holding the two toolsets.

The session benefits from one extraction as well, the reference that names the agent by ID and version:

```java
var agentRef = BetaManagedAgentsAgentParams.builder()
    .id(agent.id())
    .version(agent.version())
    .build();

var session = client.beta().sessions().create(SessionCreateParams.builder()
    .agent(agentRef)
    .environmentId(environment.id())
    .asyncTools(BetaManagedAgentsSessionAsyncToolsEnabledParams.builder().build())
    .addVaultId(vault.id())
    .build());
```

The four session inputs now read as a list: the agent reference, the environment ID, the async tools parameters, and the vault that holds credentials for the MCP server URL.